Ravi, who manages a landscaping crew, originally paid for Claude Max on his Android phone through Google Play. He upgraded to a Claude Team plan four days ago, has seen nothing returned, and fears he will be billed for both plans.

Four days is still within the normal wait. When a Pro, Max or Ultra plan purchased through Google Play is upgraded to Team, Anthropic asks Google Play to cancel the subscription and refund the unused time. These refunds usually take one to two weeks, which differs from plans bought directly from Anthropic, where the refund is issued about 24 hours after the Team payment goes through. Ravi does have one task of his own: he should open Google Play, check the subscription, and cancel it there if the Max plan is still active.